**Pairing session: a small Python script and a short-term API key for Claude Platform on AWS**

*Mira* wanted a throwaway script that asks Claude one question through Claude Platform on AWS, the Anthropic-operated service reached through AWS infrastructure. *Tomás* joined her.

**Mira:** Normally the client signs each request for me?

**Tomás:** Yes, with AWS SigV4, under the service name `aws-external-anthropic`. For that it has to find AWS credentials. Anything passed explicitly to the constructor wins, and next it reads `AWS_ACCESS_KEY_ID`, `AWS_SECRET_ACCESS_KEY` and `AWS_SESSION_TOKEN` from the environment, ahead of the remaining sources.

**Mira:** That feels heavy for twenty lines of code.

**Tomás:** The platform also supports short-term API keys for cases where SigV4 isn't practical, and simple scripts and browsers are the typical ones. You mint the key with the token-generator package for your language and hand it to the client as `api_key`.

She typed the following, with `short_term_key` holding the minted key and with `AWS_REGION` and `ANTHROPIC_AWS_WORKSPACE_ID` already exported:

```python
from anthropic import AnthropicAWS

client = AnthropicAWS(api_key=short_term_key)
client.messages.create(
    model="claude-sonnet-5-6",
    max_tokens=1024,
    messages=[{"role": "user", "content": "Hello"}],
)
```

**Mira:** Can I request 24 hours so it still works at this time tomorrow?

**Tomás:** No key lives beyond 12 hours. Three limits compete, namely the duration you request, the expiry of the credential behind the key, and that 12-hour ceiling, and the shortest one decides. When does your current credential expire?

**Mira:** In about an hour.

**Tomás:** Then a key minted from it is good for about an hour, whatever you ask for. Mint a new key when you run the script tomorrow.